# Troubleshooting: no "Export data" button in Claude

**Symptom:** You want a copy of your Claude chats, but you can't find a way to start an export.

**Check the app first.** Claude for iOS and Claude for Android don't offer exports. Switch to the Claude web app or Claude Desktop and open Settings > Privacy, where individual users on Free, Pro, Max, and Ultra plans click "Export data" to get their user information and chat history.

**Check whether you belong to a Team or Enterprise organization.** Members on these plans use the same button in the same place, but only after an organization Owner or Primary Owner has turned on the setting "Allow members to export their own data". If the button is missing for you, ask an owner whether that setting is on.

**Check whether you are the Primary Owner.** A Primary Owner of a Team or Enterprise organization doesn't see "Export data" in personal settings. The route for this role is Organization settings > Data and privacy, and what it exports is the whole organization's data.

**Related symptom:** You clicked the button, but no file appeared.

The data is delivered through a download link sent by email after the export has been processed, and there may be a small delay while it is generated. The message goes to the address associated with your Claude account, so look in that inbox. When you open the link, you must be signed in to the account to download the data.